**Q: Somebody edited one of our memories and I'd like to know when it happened and who did it. What can I get from the `anthropic_beta_bedrock_memory` data source in Terraform?**

The time comes straight from the data source. The Anthropic Terraform provider's `anthropic_beta_bedrock_memory` exposes `updated_at`, which is when the memory was last changed, and `created_at`, which is when it was created. Both are read-only Strings in RFC 3339 format.

Finding the author takes one more step. Read `memory_version_id`, the `memver_...` ID of the memory version that holds the memory's current content. Then look at `created_by` on the memory version it references, which tells you who made the change.